**"Running before the user says go"**

"Running before the user says go" is the failure mode of starting paid calls in an eval of a Claude app too early. It covers even a small pilot, if a design question such as the rubric is still open, and it covers sliding quietly from refining the rubric into executing the eval. An explicit OK from the eval's owner has to come before the first paid call. Premature runs cost trust faster than they cost tokens.